**Migrating an existing Claude Managed Agents (beta) agent to `multiagent_20261001`. All I want to change is the type. Any side effects?**

One to plan for: dynamic workflows, the ability to start workflow runs, get turned on. Switching an agent to the `multiagent_20261001` type enables them when the request leaves `workflows` out, and also when it sends `workflows: null`. Creating a new agent with that type follows the same rule.

Because silence means "on" here, write the `workflows` setting out explicitly in the same request, whichever way you want it. To make the switch without workflows, send:

```
workflows: {"type": "disabled"}
```

If you do want them, add a conditional line to the `system` prompt saying when to start a run.